Anyone redistributing the query string code copied into anthropics/anthropic-sdk-typescript under `src/internal/qs`, whether modified or not, has three conditions to meet. Specific prior written permission is needed before the names of the copyright holder or contributors can endorse or promote a product derived from the software. A binary distribution has to reproduce the copyright notice, the list of conditions and the disclaimer in its documentation and/or other accompanying materials. A source distribution has to keep that notice, list and disclaimer. Subject to these terms, use and redistribution in both source and binary forms are permitted by the BSD 3-Clause License, found in `src/internal/qs/LICENSE.md`.